**Q: commerce-agents `performance-insights` skill: what should an answer contain?**

The skill, which belongs to the merchant agent in Anthropic's anthropics/commerce-agents repository, opens with its aim in one sentence: "Give the operator a takeaway they can act on, the figure behind it, and the comparison it rests on, and say which reads it came from." That makes four parts. The operator, meaning the person running the business's back office through the agent, gets an actionable takeaway, the number that supports it, and the comparison used. The answer also says which reads, meaning the agent's tool lookups of data, supplied the figures.